**Which credential compares SIEM events with live Security posture results?**

The job touches two Compliance API sources, current results and the Activity Feed, so the credential must be able to read each of them for the organization in question. One scope does it alone: `read:org_audit`. Alternatively, combine `read:compliance_activities` (feed access) with `read:compliance_org_data` (endpoint access). Whichever route you choose, the scopes belong to a Compliance Access Key whose coverage includes that organization.